Counting every piece of user text as something a person wrote gives wrong results for sessions on users' machines. When a Claude Enterprise organization reads such a session through the Claude Compliance API, skill content that the client sent as message content looks the same as any other user text. Project instruction files also arrive as plain user-role content, `CLAUDE.md` being one example.